A quality assurance tool captures screenshots of a busy analytics web app and asks Claude Opus 4.8 what is on screen. Its developer also receives scanned engineering drawings from customers, some upside down or grainy, and has been straightening and cropping them by hand.

Claude Fable 5 fits both inputs. Compared with Claude Opus 4.8, it reads dense technical images, web applications and detailed screenshots with substantially higher accuracy, and it often spends fewer output tokens doing so.

For the poor scans, Claude Fable 5 is trained to use bash and crop tools to deal with flipped, blurry or noisy images. The developer can give the model a bash tool and a crop tool, then let it work on a difficult drawing itself before it answers.